A technical writer named Tomás runs a Python agent that tidies up Markdown files. He wants one setting that governs how much the agent may do on its own before someone has to approve an action.

In the Claude Agent SDK, that setting is the permission mode. The option is `permission_mode` on `ClaudeAgentOptions` in Python and `permissionMode` on `Options` in TypeScript, and it controls what the agent can do without approval. Tomás sets it in the options object when he starts the session.

If he starts the session with streaming input, he can also change the mode while it runs. In Python the setter is a method on `ClaudeSDKClient`, because `query()` returns a plain iterator without control methods:

```python
await client.set_permission_mode("acceptEdits")
```

In TypeScript, the equivalent `setPermissionMode()` is a method on the object that `query()` returns.